**Letter to a new teammate: how we decide when to leave Claude Haiku 5.5**

Welcome aboard. You asked why our recipe-formatting feature on Claude Platform runs on Claude Haiku 5.5 and what would make us change that.

We chose the efficiency-first approach, which means beginning on a faster, more cost-effective model. It fits early prototyping and development, tight latency limits, cost-sensitive builds, and large volumes of simple work. Our feature began as a prototype and handles thousands of plain requests. Starting this way keeps development spending down, lets us iterate quickly, and is often enough for many common applications.

The other route, capability-first, runs in reverse. A team builds on Claude Opus 5.6, optimizes its prompts, evaluates, and later tries a lower effort level (a setting that gives up some intelligence for speed and cost) or a more efficient model. We instead implement on Haiku 5.5, test thoroughly, evaluate, and move up only when a specific capability gap makes it necessary.

If you suspect such a gap, follow these four steps:

1. Write benchmark tests for recipe formatting itself. A good evaluation set matters more than any other step.
2. Run them with the prompts and data that our product really uses.
3. Compare the candidate models.
4. Balance the performance difference against the cost difference.

For step 3, record three things per model: whether the responses are accurate, how good they are in quality, and how edge cases are handled. In our product, an edge case might be a recipe that mixes units or has no ingredient list.